**Q: Is the LetsFG "20% cheaper hotels" figure based on a big independent study of thousands of properties?**

No. The figure is LetsFG's own claim, and it comes from a small comparison. LetsFG, a flight and hotel booking plugin in the Claude marketplace, says that in its last check it priced 15 well-known hotels in Paris and New York against one major booking site, using the same dates and the same guests, with taxes included. By its account, LetsFG came out cheaper on all 15 hotels, typically by 20%. The listing does not name the booking site, and the result covers those 15 hotels in those two cities.